**How to add a Server Card to an existing MCP server**

A Server Card is an optional HTTP metadata document that describes a remote MCP server for discovery before connection. These steps follow SEP-2127, created 2026-01-21 and now Final.

1. **Confirm that existing clients are unaffected.** The extension is fully backward compatible and needs no changes to core MCP protocol messages or connection flows. A client without card support can ignore your card and connect through its configured endpoint. If you postpone the work, your server keeps working through standard MCP connections and runtime discovery.

2. **Start without waiting for clients.** The migration path has three phases. In Phase 1 (optional), servers expose cards with no client support required. In Phase 2 (recommended), clients fetch cards for enhanced discovery and pre-connection validation. In Phase 3 (future), the ecosystem builds tooling for registries, security scanning and automated discovery. Publishing your card is Phase 1 work.

3. **Look at the implementation for your language.** The proposal lists two SDK implementations, both experimental. For Python, python-sdk#2951 covers server-side card construction and serving, client-side fetch and validation, and Pydantic models for the `ServerCard` shape. For Go, go-sdk#1024 is a server-side reference implementation that constructs and serves cards.

4. **Screen the content.** Anyone can read a card. It MUST NOT contain credentials, internal network topology, proprietary logic, or data specific to a user or session.

5. **Choose a location.** Any unreserved URI is allowed, and `<streamable-http-url>/server-card` is the recommended one.